**What a session store adapter must preserve**

Order and content both have to survive the round trip through a custom Claude Agent SDK session store. Whatever `append` receives is saved in sequence, `load` hands it back in the identical sequence, and every item that comes out is deep-equal to the item that went in. The adapter need not interpret the values, as they are opaque and JSON-safe. Their type, an object of the form `{ type: string; ... }`, is called `SessionStoreEntry`. In Python, the two methods of the `SessionStore` protocol use it like this:

```python
async def append(
    self, key: SessionKey, entries: list[SessionStoreEntry]
) -> None: ...
async def load(self, key: SessionKey) -> list[SessionStoreEntry] | None: ...
```